An architecture practice is wrapping up a building project and clearing Claude's data from the project's Slack channel. The partners may want to reread some design discussions with Claude next year, and the developer assumes that a restore is possible if anyone asks.

A channel removal through the Claude Tag API (beta, Claude Enterprise organizations only) can't be undone. It deletes the channel's configuration, sessions, memory, routines (scheduled tasks), and artifacts. Two preparations come before the delete request. First, the developer checks the channel in claude.ai, because removal also deletes configuration that the API doesn't show, such as the channel's list of plugins. Second, he exports any transcripts that must be kept. Those transcripts name the channel by its agent ID, so that is the identifier to look for when picking out the project's conversations.